**My colleague reads project tags with the `ant` CLI and never sets any special header. I'm writing raw HTTP calls. Do I need one?**

Yes. Every request to Get Project Tags (`GET /v1/organizations/apps/projects/{claude_project_id}/tags` in the Claude Admin API) must include this beta header:

```
anthropic-beta: ce-project-tags-2026-10-09
```

Your colleague's requests carry it too. The `ant` CLI and the SDKs add the header automatically, which is why nobody using those tools has to think about it. When you build the request yourself, for example with curl, setting it is your job, and a request that omits it returns `404`. The endpoint belongs to the Admin API for project tags, which is in beta for eligible Claude Enterprise organizations.